Dmitri, a data engineer, is signed in to AWS on his laptop and Claude works fine there. When he starts a coding session on the team's build server over SSH, his laptop login doesn't carry over.

This is how Claude Desktop on 3P behaves with an Amazon Bedrock named profile, the AWS config entry selected by `inferenceBedrockProfile`. In SSH remote sessions, Claude Code signs in on the host, meaning the remote machine, and not on the device that runs the app. Each host therefore needs a profile of the same name. If the managed configuration names `claude-desktop`, the build server must also define a profile called `claude-desktop`. If that profile needs a sign-in, Dmitri signs in to it on the build server. Any other host he connects to needs the profile as well.